**Start and end fields of Claude API citations: base and boundary**

The `start_*` and `end_*` fields of a citation follow one shared rule and one rule that varies. Shared: `end_char_index`, `end_page_number` and `end_block_index` are all exclusive, meaning the end position itself is not part of the cited passage. Varying: counting begins at 0 for characters in plain text and for blocks in custom content, but at 1 for PDF pages. Text found on page 5 of a PDF is reported with start 5 and end 6. The first block of a custom content document is reported with start 0 and end 1.